**Q: I handle the infrastructure side for our team. How much domain setup does the Resend connector for Claude cover?**

The Resend connector in the Claude marketplace can create, list, get, update, remove and verify sender domains, the domains that your email is sent from. It can configure three kinds of settings on them: tracking, TLS, and sending/receiving capabilities. Domain claims are covered as well, since the connector can both create and verify them. The related tools include `create-domain` and `create-domain-claim`. An AI agent using the connector can therefore add a sender domain, adjust its configuration and verify it from natural-language requests.